**Q: I opened the riv2025-long-horizon-coding-agent-demo repo and saw `claude_code.py`. That's the entry point, isn't it?**

No, the entry point is `bedrock_entrypoint.py`. In anthropics/riv2025-long-horizon-coding-agent-demo, that file is the orchestrator: it runs in the Docker container on AWS Bedrock AgentCore and hands off to `claude_code.py`.

`claude_code.py` is the 2000-line agent session manager, and it runs the agent loop. Within that loop, the Claude SDK talks to Bedrock and the code for the app is written to disk. Both files sit at the top level of the repository, next to the `Dockerfile` and `Makefile`. The repository is archived, and its code is provided as-is for reference.